**Q: Is there a setting to make Claude's memory for a chat bigger?**

There isn't. That working memory is called the context window, and its size is fixed for your plan, so you can't increase it. You can stretch the space you have, and ease your usage limits too, in these ways:

- Use projects, which load only relevant content.
- Shorten your project instructions.
- Remove project files you no longer use.
- Turn thinking off on models that have a thinking toggle. On models where thinking is always on, such as Claude Opus 5.5 and Sonnet 5.5, pick a lower effort level instead.
- Lower the effort level for routine tasks.
- Turn off connected apps a conversation doesn't need, and ask Claude not to search the web when current information isn't required.